Where does an ID like `"skill_abc123"` from the Claude Platform Skills API get used? It goes on the Managed Agents agent definition when a custom skill is attached, as the value of `skill_id`. Anthropic skills put a name such as `"xlsx"` in that field instead. This TypeScript call on the SDK's `beta` namespace omits `version`, so `"latest"` applies; a specific version number could be given instead.

```ts
const agent = await client.beta.agents.create(
  {
    name: "Financial Agent",
    model: "claude-opus-5-6",
    system: "You are a financial analysis agent.",
    skills: [
      { type: "custom", skill_id: "skill_abc123" },
    ],
  }
);
```